An alert fires at a greeting-card company: "Stop failed, 0 requests stopped." Its monitoring script halts a bulk verse-writing job on Claude, reads the tally in the immediate reply and treats a zero as failure.

The check runs too early. In the Message Batches API, `request_counts` tallies the requests still processing and those with each result type. In an example response returned right after a cancel call on a two-request batch, it reads:

```json
{
  "processing": 2,
  "succeeded": 0,
  "errored": 0,
  "canceled": 0,
  "expired": 0
}
```

Both requests are still counted under `processing`, and none is yet counted as `canceled`. The sign that the call took effect is `processing_status` showing `canceling`. The script should poll the batch until that status is `ended` and read the counts then, keeping in mind that requests processed before the cancellation might have results.